# Choosing a Claude Tag Prompt for the Answer You Need

Claude Tag finds answers for Slack channels and replies in the thread. It covers policy lookups, runbook checks, prior decisions and answers taken from the channel alone. The right prompt depends on what you already know. The first three cases below search documents, so the channel needs a "Knowledge and docs" connection, such as Google Drive, Notion or Confluence.

**You know the topic but not the document.** Ask for the policy and for the document that states it, so that you can open it and check the answer instead of trusting a recollection.

```text
@Claude what's our policy on data retention, and which doc says so?
```

**You know the document but don't want to re-read it.** Name both the document and the question. Requesting a quote gives you evidence instead of a bare yes or no.

```text
@Claude does the launch plan cover the EU rollout? Quote the relevant section if it's there.
```

**You know the document, but your link is old.** For a file that is recreated regularly, ask for the current one and its location.

```text
@Claude find the latest pricing deck and post where it lives.
```

**The matter was settled in the channel.** No connection is needed here. Claude Tag answers from that channel's history and from its memory, meaning the channel knowledge it has accumulated.

```text
@Claude what did this channel decide about the retention policy, and when?
```